A concert-ticket exchange bot already runs on a lower-cost Claude model, and its developer expects an automated search to shave the bill regardless. Anthropic's results with the Claude API skill's `/claude-api hillclimb` search in Claude Code suggest caution.

Two searches ran on tau2-bench retail with earlier models. The first started from Claude Opus 5 and found Claude Sonnet 5 at `low` effort 61% cheaper within 2 points. Effort and model changes produced the savings, and prompt edits brought no durable gain. The win was narrow: the pass rate stayed inside the band set beforehand by a fraction of a task, and ended below the stricter floor the search used for its own verdicts.

The second search began from the lower-cost model at its default effort, much like this bot, and kept nothing. The developer can run the search but should allow for an empty result.